**Searching my Claude for M365 traces for a connector's tool name returns nothing. Why?**

The telemetry that Claude for M365 (the add-ins for Excel, PowerPoint, Word, and Outlook) exports to your OpenTelemetry collector records connector tool names as `mcp_tool`. That holds in both places you might look: on the spans and on the `office_agent.*` log records. Query for `mcp_tool` when you want to find connector activity. If a call still seems to be missing from your traces, keep in mind that a few kinds of tool call produce no tool span.